The Nimble plugin, a web data toolkit in the Claude marketplace, provides two complementary skills. The first is the Web Expert, which handles immediate data retrieval from the live web. The second is the Agent Builder, a reusable skill for creating structured extraction workflows that run at scale. One skill serves requests for data needed right away, while the other produces workflows meant to be run again.